A developer building an internal config-cleanup bot lets Claude edit YAML files, and when an edit fails, her handler sends back an empty string. Nothing in that reply tells Claude what went wrong.

With the text editor tool (`str_replace_based_edit_tool`, type `text_editor_20250728` for Claude 4 and later models) on the Messages API, her application runs each command, so it also reports each failure. The report is a `user` message holding a `tool_result` block. Three fields matter: `tool_use_id` repeats the `id` of Claude's `tool_use` block, `content` carries a descriptive error string, and `is_error` is `true`.

```json
{
  "role": "user",
  "content": [
    {
      "type": "tool_result",
      "tool_use_id": "toolu_01A09q90qw90lq917835lq9",
      "content": "Error: Permission denied. Cannot write to file.",
      "is_error": true
    }
  ]
}
```

The same shape serves missing files, failed replacements and permission problems, with only the message and the ID changing.